A newsroom developer listed a fact-checking agent for her editor agent, and direct delegation works. When the editor runs a large background job over the archive, though, the fact-checker is not among the agents it can pick.

In Claude Managed Agents (beta), the `multiagent` block holds two independent lists. `subagents.predefined_agents` names the agents that the agent can delegate to itself. `workflows.predefined_agents` names those that a workflow, a background program running many agents, can use. Both start empty, and adding an agent to one leaves the other unchanged. She needs the fact-checker in both:

```json
{
  "multiagent": {
    "type": "multiagent_20261001",
    "subagents": {
      "type": "enabled",
      "predefined_agents": ["agent_01J8XkN5uT3vHpLqRfWdY2"]
    },
    "workflows": {
      "type": "enabled",
      "predefined_agents": ["agent_01J8XkN5uT3vHpLqRfWdY2"]
    }
  }
}
```

This `multiagent_20261001` type is not offered on Amazon Bedrock.